Claude Platform on AWS changes the path to Amazon Bedrock zero data retention (ZDR) for end customers if your user profiles are kept there: ask your Anthropic account team how to get ZDR. A second special case is having no Anthropic organization, which can happen when a company uses Claude only through Amazon Bedrock. The admin then creates a free account at https://portal.anthropic.com and selects **Company or organization**, before anyone requests access. Your user profiles get created in that organization later.